Bundles that Claude Tag manages for itself are invisible to the Claude Tag API, a beta offered only to Claude Enterprise organizations. The API leaves them out of its lists, and requests for them return `404`. A channel's own Bundle is one example: Claude Tag creates it for a channel, and people change it in claude.ai.